# Questions and Answers on Maintaining a CLAUDE.md

These answers come from "Using CLAUDE.md files: Customizing Claude Code for your codebase," which Anthropic published on November 25, 2025 to explain the file's structure, best practices and tips for Claude Code.

**How does Claude Code get the file's contents?**
CLAUDE.md becomes part of Claude's system prompt. It is a special configuration file, and its context on project structure, coding standards and preferred workflows is loaded when each conversation starts.

**Must it follow a template?**
No format is required. The guide's own sample, a Markdown file for a fictional API project, uses six headings: Project Context, About This Project, Key Directories, Standards, Common Commands and Notes. The recommendation is to keep the file concise and human-readable, like documentation that humans and Claude both have to understand quickly.

**What can it cover?**
The guide lists common bash commands, core utilities, code style guidelines, testing instructions, repository conventions, developer environment setup and project-specific warnings.

**Is `/init` of any use when a project already has the file?**
Yes. `/init` is the Claude Code command that analyzes a project and generates a starter CLAUDE.md. When a file exists, Claude reviews it and suggests improvements based on its exploration of the codebase.

**What should happen once `/init` has run?**
Four steps are suggested. Review the generated content for accuracy. Add workflow instructions that Claude could not infer, including branch naming conventions, deployment processes and code review requirements. Remove generic guidance that does not fit the project. Commit the file to version control so that the team benefits.